A podcast studio's show-notes tool runs without trouble on Claude Opus 5.5. Its developer changes the model to Claude Opus 5.6, and requests start returning a `400 invalid_request_error`: "In order to access this model, your organization or workspace must have data retention enabled."

The studio's workspace happens to be set to zero data retention (ZDR). Claude Opus 5.6 returns this 400 for ZDR, or for retention below the required 30 days, unless Anthropic has authorized the organization to use this model with ZDR. The earlier setup worked because Claude Opus 5.5 has no such requirement. Claude Sonnet 5.6 has none either.

What needs inspecting is the retention configuration of the organization or workspace, since a valid request body fails the same way. A team that reaches Claude Opus 5.6 through a cloud platform may need to turn on 30-day retention there.